**`kubectl get pvc` versus `kubectl get sandboxes` after a reinstall**

Comparing these two listings reveals orphaned volumes after a reinstall of the self-hosted Claude Managed Agents sandbox chart:

```bash
kubectl -n cma get pvc
kubectl -n cma get sandboxes
```

A sandbox deleted before the owner references were updated, which is step 6 of the `v1beta1` move, leaves its volume behind under the name `workspace-<sandbox-name>`. Remove such a volume only if its sandbox is absent from the second listing. The files on a deleted volume are gone permanently.